A 400 error on a resumed Claude Fable 5.2 conversation is worth tracing back to recent edits. If `system`, `tools`, or an earlier message changed after the conversation was stored, the request may have failed the prefix check, which Claude Fable 5.2 answers with that status code. Two approaches change instructions midway without editing what came before. One places them in the newest turn. The other, which works only where mid-conversation system messages are available, appends a system message.